**The Claude API deprecation schedule and Amazon Bedrock**

The Claude API's deprecation schedule is not a reliable guide to dates on Amazon Bedrock. Bedrock is a partner-operated platform, and on such platforms the partner sets the lifecycle dates, which can differ from the ones Anthropic uses for the Claude API. For the current retirement date of a Claude model on Bedrock, consult Amazon Bedrock's model lifecycle page.